# Whose network is a Claude Code session using?

What a Claude Code session can reach depends on where it runs. A cloud session runs inside a cloud environment, and that environment allows or denies network access. Cloud sessions are offered on Pro, Max, Ultra, and Team plans, and to Enterprise users whose seat includes Claude Code.

The **Default** environment uses **Limited** network access, under which sessions reach package registries and other allowlisted domains. The default allowed domains apply when **Allow package managers** is checked under **Limited**, which is the state of a new environment. Despite the checkbox's name, the list extends past package registries.

One group, "Schema and configuration," holds four hosts. JSON Schema contributes json-schema.org and www.json-schema.org, and the other two are json.schemastore.org and www.schemastore.org. A session in a new environment can therefore download a schema from any of those four hosts.

Another group covers the Model Context Protocol (MCP) with a single wildcard entry, `*.modelcontextprotocol.io`. It is reachable under the same condition: **Limited** access with the checkbox on.

Organizations with the unified HIPAA configuration applied are an exception to both groups. The domains their sessions can reach are set out separately, under "Network access with the unified HIPAA configuration."

Remote Control works differently. It links the web and mobile interfaces to a session on your own machine, so the session uses that machine's network and files and has no cloud environment. A developer who wants to steer Claude Code from a phone while it works with files and hosts available on their laptop would use Remote Control in place of a cloud session.